A work order written as `wo 88202` appears in the worked example of the claude-for-manufacturing consolidated dataset contract next to the key `WO-88202`. Two columns hold them, `production_wo_verbatim` and `production_wo`, and production tabs require the pair. Every join key is paired this way. Sales tabs need `sales_order`, lot and inspection tabs need `lot_number`, and asset, downtime and maintenance tabs need `asset_id`. `purchase_orders` needs `supplier_id`, and any part-keyed tab, `inventory` among them, needs `part_number`, each with its own `_verbatim` companion.